A usage tier on Claude Platform on AWS determines two things together: the organization's rate limits and its monthly spend cap. Tiers are fixed steps, so a move to a higher one raises both values at once. The move can happen automatically as the organization builds a history of paid AWS Marketplace invoices.